Imagine a chat that starts with a `system` message and adds a `developer` message after the fifth turn. The OpenAI API allows that placement. Sent to Claude via Anthropic's OpenAI SDK compatibility layer, the late instruction no longer sits where it was written. All messages of those two roles are concatenated, one `\n` between each, and the combined string precedes the whole conversation as the top-level `system` field. For system instructions partway through a conversation, the native Claude API offers mid-conversation system messages.